A market analyst uses Claude Code for long research sessions comparing hundreds of suppliers. He learned to split the work into batches because web lookups ran out after 200, and he still restarts out of habit.

The cap he was hitting is the WebSearch limit. Claude Code 2.1.359, released January 5, 2027, raised its default from 200 to 1,000 calls, so on that version a session has five times the earlier room with no configuration. Running `claude --version` tells him which version he has installed.

If 1,000 is the wrong number for his work, the environment variable `CLAUDE_CODE_MAX_WEB_SEARCHES_PER_SESSION` sets a different limit. For example, to start a session with 1,500 calls:

```bash
CLAUDE_CODE_MAX_WEB_SEARCHES_PER_SESSION=1500 claude
```

Without the variable, the default of 1,000 WebSearch calls applies.